A translation run over a product catalog has to be done before a launch, so the finish time of the job matters more than any single reply. On the Claude API, two agent-loop efficiency levers apply. Independent tasks can run at the same time, up to the point where rate limits set the ceiling. Alternatively, multiple catalog entries can share a single request, known as packing, which alters the input that the model reads.